A data engineer at a retail company knows that his team has created well over a hundred Message Batches, yet his status script for the Claude API always prints exactly twenty. He suspects that older ones were lost.

Twenty is simply the default page size. The List Message Batches endpoint (`GET /v1/messages/batches`, in the beta API reference) has an optional `limit` query parameter for the number of items returned per page. When it is omitted, the value is `20`. It accepts values from `1` to `1000`.

```bash
curl "https://api.anthropic.com/v1/messages/batches?limit=200" \
    -H 'anthropic-version: 2026-10-21' \
    -H "Authorization: Bearer $ANTHROPIC_API_KEY"
```

With `limit=200` he receives up to 200 batches in one page. No single page can exceed 1000, so a longer history has to be fetched across several pages.